Not yet sure where a desktop agent will be deployed? It might end up on the Claude API, Claude Platform on AWS, Amazon Bedrock, Amazon Bedrock (bedrock-runtime), either Microsoft Foundry offering (hosted on Anthropic or on Azure) or either Claude Models on Google Cloud offering (Anthropic managed or Google managed). Three Opus models, two Sonnet models and one Haiku model have the computer use tool available outside beta on all of them: Claude Opus 4.8, Opus 5, Opus 5.5, Sonnet 5, Sonnet 5.5 and Haiku 5.5.